The social-content-engine skill in Anthropic's small-business plugin has Claude present a pre-flight Canva budget at Step 4. The budget states calendar rows times candidates, the number of designs that results and the approximate API calls, and asks whether to proceed at the default of 3 candidates per row:

```
Step 4: "8 Canva rows × 3 candidates = 24 designs, ~120 API calls.
Proceed at default 3 candidates per row?"
```

Without it, the skill's gotchas file warns, the owner can hit quota mid-campaign (`RATE_LIMIT_EXCEEDED`) with no clear recovery path.